**Cluster conditions to check before choosing `closed` egress**

*Planning self-hosted Claude Managed Agents across GKE and AKS. Anything about the clusters themselves that would stop no-internet sandboxes from running?*

Two things. The first applies to every Kubernetes cluster, whatever the provider: in `egress.mode: closed`, the setting that blocks a sandbox's internet access, a sandbox doesn't start if it can reach a DNS server on its own node. NodeLocal DNSCache is one example of such a server, so find out whether your nodes run it.

The second is specific to Azure Kubernetes Service. AKS has additional requirements for `closed` mode, and you must meet them first, before you configure the mode. Satisfying them doesn't remove the node DNS condition, which holds on AKS as well.